**`limits.max_event_read_bytes` and out-of-memory risk**

`limits.max_event_read_bytes` caps the bytes of one thread's events that a self-hosted Claude Managed Agents server reads into memory. A higher number allows bigger reads but supplies no extra memory to hold them, and raising the setting by itself can make the server run out of memory. Longer sessions call for a different change: a larger memory limit on the container. At the setting's default of `0`, the read limit is derived from that memory limit.